Placeholder values appear in the Compliance API Activity Feed on account-level activities (entries belonging to a member's account) that were recorded for a member on a domain the parent organization has not verified:

| Field | Returned value |
| --- | --- |
| `ip_address` | `0.0.0.0` |
| `user_agent` | `UNKNOWN` |
| Each `previous_value` and `current_value` in `claude_user_settings_updated` | `null` |

Verifying the domain restores most of these details, though some may remain unavailable.